Captions in a lecture video search tool are meant to point at diagrams inside 1920x1080 slide frames. Its developer reasoned that a standard-tier Claude model (anything other than Claude 4.7 and later) has a 1568 px maximum edge, so each frame must become 1568x882. Pointers converted with that size land too close to the top left corner.

The edge is only one of two limits in the Claude API. The other is 1568 visual tokens, counted as `ceil(width / 28) * ceil(height / 28)`. Claude chooses the largest aspect-preserving size that meets both. At 1568x882 the frame would cost 56 * 32 = 1792 tokens, which is too many. The size actually processed is 1456x819, at 52 * 30 = 1560 tokens.

The tool should compute the resized size from both limits and convert with `x * 1920 / 1456` and `y * 1080 / 819`.